**Sandbox contents in Claude Managed Agents**

The sandbox in Claude Managed Agents (beta) is the execution space for two kinds of tools: `bash` and the file tools. Three other parts of the system are deliberately kept out of it. One is the agent loop, which runs on Anthropic's servers. Another is session history, which is stored on Anthropic's servers until the session is deleted. The third is vault secrets, meaning the credentials you keep in a vault for the agent's use. Keeping these three parts outside the sandbox is by design.